**Requests still succeed after the bucket broke**

Late one evening, an engineer on a hotel concierge chatbot realizes that a permissions change has stopped Anthropic from writing to the company's bucket. The chatbot is still answering guests, so she wonders whether the repair can wait until next week.

It can't safely wait. With customer-owned storage under Enterprise Frontier Safeguards (EFS, in beta), that bucket receives Sealed Safety Data: the encrypted prompts, responses and model reasoning used for automated safety monitoring. When Anthropic can't write this data, requests to the workspace continue to work for a grace period of up to 24 hours. Once the grace period ends, Anthropic might refuse them. The rule is the same for Amazon S3 and for Google Cloud Storage.

Working requests are therefore no proof that storage is healthy. She should restore Anthropic's access well inside the 24 hours and tell her Anthropic account team right away.